**Worked example: a payments team configures Claude Code in a monorepo**

Suppose a team owns a payments service inside a large monorepo and wants Claude Code to suit its work without affecting other teams. The choices below apply advice from Anthropic's May 14, 2026 article on large codebases. Two mechanisms do most of the work: skills, which are packaged instructions loaded on demand, and hooks, which are scripts triggered by events.

**Deployment knowledge.** The team has a deployment skill that is relevant only to its own service. Skills can be scoped to specific paths, so the team binds this one to the payments directory. It never auto-loads when someone works in another part of the monorepo.

**Session start.** A start hook loads team-specific context dynamically. Each developer receives the right setup for their module with no manual configuration.

**Linting and formatting.** The team runs these checks through hooks instead of writing them as instructions. Hooks enforce the rules deterministically, which Anthropic says yields more consistent results than relying on Claude to remember.

**Session end.** A stop hook reflects on what happened and proposes updates to CLAUDE.md, the context file Claude reads at the start of every session, while the context is still fresh. Anthropic notes that most teams see hooks as a way to prevent Claude from doing something wrong, and it regards this kind of continuous improvement as their more valuable use.

**Sharing a skill more widely.** If the team later writes a skill that others need, a real case from the article shows one route. A large retail organization built a skill linking Claude to its internal analytics platform, letting business analysts pull performance data without leaving their workflow. It shipped the skill as a plugin, a single installable package, ahead of the broad rollout to the business.